# Code review: loading hints in an MCP server's tool list for Claude Code

A pull request for a ticketing MCP (Model Context Protocol) server adds metadata to its `tools/list` response. Claude Code's tool search normally defers MCP tool definitions until Claude needs them, and the author wants one tool available from the start.

```json
{
  "name": "search_tickets",
  "description": "Searches the ticket tracker by keyword",
  "_meta": {
    "anthropic/alwaysLoad": true
  }
}
```

**Comment 1: placement is correct.** A server author steers one tool's loading through `"anthropic/alwaysLoad"` inside that tool's `_meta` object. With `true`, Claude Code loads `search_tickets` upfront, and this value doesn't make startup wait for the server.

**Comment 2: the README overpromises.** It says the tool "is always loaded." Whoever adds the server to Claude Code has a server-wide `alwaysLoad` field in their own configuration, and it can override the author's choice. In particular, they can still defer every tool on the server.

**Comment 3: the planned `false` on the export tool has conditions.** That value needs Claude Code v2.1.285 or later. It keeps a tool deferred against a user's `"alwaysLoad": true` only if the server arrives through `--mcp-config`, an Agent SDK application, or a plugin. For any other server, the tool loads upfront.

**Comment 4: watch the description length.** A tool that loads upfront is cut at 4,096 characters by default, while one loaded through tool search gets 16,384. Users on v2.1.280 or later can set `CLAUDE_CODE_MAX_MCP_DESCRIPTION_LENGTH`, whose single number replaces both limits, and the 4,096-character limit on server instructions as well. A value of `8192` would give `search_tickets` more room and give search-loaded tools less. Keep the important words near the start of the description.